Claude Haiku 5.5 and Claude Haiku 4.5 differ in their status for interleaved thinking (reasoning between tool calls) in the Messages API. Across Claude Models on Google Cloud (Google managed), Microsoft Foundry (hosted on Anthropic) and Microsoft Foundry (hosted on Azure), Claude Haiku 5.5 is Available. Claude Haiku 4.5 is in beta on the same three platforms, where it needs the `interleaved-thinking-2025-05-14` header and the deprecated extended thinking together.